**Q: I'm the one sitting with the auditors for the walkthrough, and I can't keep all our policies in my head. Can Claude help me prepare for their questions?**

Claude Cowork in the Claude desktop app can read each policy in your folder and write a one-page cheat sheet for you to use when auditors ask questions. Specify what you want for every policy: what it covers, when it was last updated, and the 2-3 key requirements you should be able to explain. A prompt like this does it:

```
Read our policies folder and create a one-page reference doc. For each
policy: what it covers, last updated date, and the 2-3 key requirements
I should be able to explain.
```